# Decision guide: which form of the Create Environment call fits your platform

Create Environment (`POST /v1/environments`) is a beta endpoint that creates a cloud or self-hosted environment. It has example calls for three platforms: the Claude API, Claude Platform on AWS, and Google Cloud (Anthropic managed). All three examples carry an identical JSON body and send `Content-Type: application/json`, `anthropic-version: 2026-10-21` and `anthropic-beta: managed-agents-2026-04-01`. The platform decides three things: the URL, the way the call is authenticated, and how the workspace is named.

**You call the Claude API with an Anthropic API key.** Post to `https://api.anthropic.com/v1/environments` and add `Authorization: Bearer $ANTHROPIC_API_KEY`. The example names no workspace.

**You use Claude Platform on AWS.** The URL contains your region: `https://aws-external-anthropic.$AWS_REGION.api.aws/v1/environments`. AWS SigV4 request signing takes the place of an Anthropic API key, and the workspace travels in a header. The curl options are:

```bash
--aws-sigv4 "aws:amz:$AWS_REGION:aws-external-anthropic" \
--user "$AWS_ACCESS_KEY_ID:$AWS_SECRET_ACCESS_KEY" \
-H "x-amz-security-token: $AWS_SESSION_TOKEN" \
-H "anthropic-workspace-id: $ANTHROPIC_AWS_WORKSPACE_ID"
```

**You use Google Cloud (Anthropic managed).** Both the project and the workspace ID are part of the path:

```
https://claude.googleapis.com/v1/projects/$ANTHROPIC_GOOGLE_CLOUD_PROJECT/locations/global/workspaces/$ANTHROPIC_GOOGLE_CLOUD_WORKSPACE_ID/invoke/v1/environments
```

Authentication is a bearer token produced by gcloud: `Authorization: Bearer $(gcloud auth application-default print-access-token)`.

| Platform | Host | Authentication | Workspace in the example |
| --- | --- | --- | --- |
| Claude API | `api.anthropic.com` | API key as bearer token | not specified |
| Claude Platform on AWS | `aws-external-anthropic.$AWS_REGION.api.aws` | SigV4 plus session token header | `anthropic-workspace-id` header |
| Google Cloud (Anthropic managed) | `claude.googleapis.com` | gcloud access token as bearer token | URL path |